How many Claude models can a small wedding-planning startup pick from? Its developer is filling in a shortlist for a seating-chart and vendor-email assistant, counts 18 current models, and notes that the company is not a verified organization.

The answer is 15. The three left out are the Mythos models, `claude-mythos-5-2`, `claude-mythos-5-1` and `claude-mythos-5`, which are Active for verified organizations only. The shortlist for the Claude API therefore holds these IDs:

- Fable (three): `claude-fable-5-2`, `claude-fable-5-1`, `claude-fable-5`
- Opus (six): `claude-opus-5-6`, `claude-opus-5-5`, `claude-opus-5`, `claude-opus-4-8`, `claude-opus-4-7`, `claude-opus-4-6`
- Sonnet (four): `claude-sonnet-5-6`, `claude-sonnet-5-5`, `claude-sonnet-5`, `claude-sonnet-4-6`
- Haiku (two): `claude-haiku-5-5`, `claude-haiku-4-5`

Each ID goes into the request exactly as written, since a guessed or constructed ID causes an API error.